Teach For America, Anthropic's partner on the Claude Academy course AI Fluency for K-12 Educators, has a mission centered on leaders. It sets out to find extraordinary leaders, develop them, and support them, so that they can transform education and expand opportunity for all children.